Planning in the code-modernization plugin depends on three earlier steps, `assess`, `map` and `extract-rules`, which run first and produce the files the plan is built from. Those files are `ASSESSMENT.md`, `topology.json` with its neighboring `.mmd` files, and `BUSINESS_RULES.md`. A same-technology uplift can do without the rules file and let `extract-rules` wait, because the code is kept and the recorded baseline serves as its Behavior Contract. The viewer `TOPOLOGY.html` holds minified data and is off the reading list. These reading rules belong to the `modernize-brief` command, which instructs Claude to report any absent required file and go no further.